**Q: How big does an improvement in an AI result need to be before I trust it?**

Bigger than the difference between two runs of the same test. Lesson 38 of AI Fluency for Scientists, a beta course on Claude Academy, gives the rule: before you believe a change in any AI result, run the same test twice. A gain that is no bigger than the difference between those two runs is not a gain. For example, if two identical runs of your five-item benchmark in Claude differ on one item, a new model that passes one more item hasn't shown that it is better at your work.